`yyyy-MM-ddTHH:mm:ssZ` and `yyyy-MM-ddTHH:mm:ss` are the two time formats described for the Zoom REST API by the `build-zoom-rest-api-app` skill in the partner-built Zoom plugin (anthropics/knowledge-work-plugins). The first, with its `Z` suffix, is UTC time. The second has no `Z`, means local time, and uses the `timezone` field. The skill warns that some report APIs only accept UTC, so the API reference should be checked for each endpoint.